**Finding the specific reason behind a failed List Bundle Domains call**

Gareth's monitoring job logs only the HTTP status when a request fails. This morning it recorded a 403 while fetching the hosts that a Claude Tag Bundle allows or blocks, and the number alone tells him too little.

For List Bundle Domains, a beta endpoint of the Claude API, the endpoint-specific code sits in the response body at `error.details.error_code`. Gareth updates the job to parse the body and log that value, which could be `api_key_scope_missing`, for example. All of the codes listed for this endpoint share status 403, so the field is what tells them apart.

The endpoint can also return the general HTTP errors of the Claude API, as any method can. Gareth therefore keeps a fallback branch that logs the status and full body for failures that match none of the listed codes.